Parallel tool calls in the Claude Messages API can mix a server tool, such as web search, which the API runs, with a client tool, which your code runs. For such a group the API holds off on the server tool and responds with `stop_reason: "tool_use"`, giving you the chance to run the client tools first. Here `web_search` has not run yet:

```json
{
  "stop_reason": "tool_use",
  "content": [
    {
      "type": "server_tool_use",
      "id": "srvtoolu_01HxbWnMRmbWyMfUtJKC45rA",
      "name": "web_search",
      "input": { "query": "example article" }
    },
    {
      "type": "tool_use",
      "id": "toolu_01PjgRJLbXrXEMZwDNYLnBqk",
      "name": "run_command",
      "input": { "command": "uname -a" }
    }
  ]
}
```